It is two in the morning, and Hana, the on-call engineer at a ticketing company, wants to inspect an agent run on AWS from a bare terminal. She has AWS credentials exported in her shell and no project checked out.

One curl command against Get Session (Amazon Bedrock), a beta Claude API endpoint, fetches the Managed Agents session. Hana sets `AWS_REGION` and `SESSION_ID`, then runs:

```bash
curl https://bedrock.$AWS_REGION.amazonaws.com/anthropic/v1/sessions/$SESSION_ID \
    -H 'anthropic-version: 2026-10-21' \
    -H 'anthropic-beta: managed-agents-2026-04-01' \
    --aws-sigv4 "aws:amz:$AWS_REGION:bedrock" \
    --user "$AWS_ACCESS_KEY_ID:$AWS_SECRET_ACCESS_KEY" \
    -H "x-amz-security-token: $AWS_SESSION_TOKEN"
```

The `--aws-sigv4` and `--user` options sign the request with her AWS access key pair, and the last header carries her session token. The two `anthropic-` headers are optional. A 200 response holds the session as JSON, including its `status` and `usage`.